Tomorrow morning, a junior accountant has a one-on-one meeting with her manager, and she is unsure how to raise a concern about her workload. She would like advice that reflects this particular manager.

With the Cloverleaf plugin for Claude, she connects her Cloverleaf account and asks Claude about the people she works with. Cloverleaf's marketplace listing gives three sample requests: "How do I work best with Dana?", "Help me prep for my 1:1 with my manager," and "How should I give this feedback?" The second one matches her need. According to the listing, Claude looks up colleagues in the organization, pulls their assessment-based insights, and responds with specific, behavior-based guidance instead of generic advice. She needs a Cloverleaf account with completed assessments, and Claude only surfaces people and insights she is already allowed to see in Cloverleaf.